**Scope of the `try` block in a manual streaming tool loop**

*Manual loop, Python SDK, Claude API, eager input streaming on. Which lines need the `ValueError` guard, and does it catch every bad input?*

The guard wraps the stream, because the stream iterator is what raises. A `try` around only the final-message read is in the wrong place.

```python
try:
    with client.messages.stream(
        model="claude-opus-5-6",
        max_tokens=64000,
        tools=tools,
        messages=messages,
    ) as stream:
        for event in stream:
            if event.type == "input_json":
                print(event.partial_json, end="", flush=True)
        response = stream.get_final_message()
except ValueError:
    ...  # re-issue the turn, with a retry cap
```

It fires only for tool-input JSON that the SDK cannot parse at all. With `eager_input_streaming` enabled, truncated input yields a partial object (check `stop_reason == "max_tokens"`), and malformed JSON can yield a silently truncated one, so validate before running the tool. API errors are not `ValueError` and propagate.